Update Work Item (`POST /v1/environments/{environment_id}/work/{work_id}`), the beta Claude API endpoint for patching a work item's metadata, authenticates with a Claude API key. Two other credentials are refused: the environment key and the work item's own `secret`. The rule differs by platform. Callers on Claude Platform on AWS, or on Claude Models on Google Cloud (Anthropic managed), present that platform's credentials in place of a Claude API key.